**Q: Main uses of Claude in front-office research and diligence?**

Anthropic's guide "The AI investment firm" names four:

1. Updating and building models in Excel, from rolling a coverage model forward to building leveraged-buyout models.
2. Processing events overnight, such as an earnings release handled by a scheduled agent.
3. Researching the team's archives, through Claude Enterprise's connections to internal document search, vendor data and the research management system.
4. Conducting deep research, diligence and red-teaming, which covers cited reports, diligence checklists and arguing the bear case against the team's own thesis.

All four are aimed at analysts and deal teams, who work with Claude as the first reader across their coverage universe.